**The one-organization-per-email rule in the Claude Console**

The Claude Console allows a single email address to create only one organization. If that address has already created one, signing up again routes back to that organization rather than starting another. Creating a new organization takes a work email address that isn't already registered with Anthropic. The rule covers creation only: the same email can be invited to other organizations and switch between them.